**Worked example: a Python cloud environment with restricted network access (Claude API, beta)**

Suppose a data-analysis task needs `pandas` and `numpy` and has to call one outside service, `api.example.com`. The curl request below creates a suitable cloud environment through the Claude API's beta Create Environment endpoint.

```bash
curl https://api.anthropic.com/v1/environments \
    -H 'Content-Type: application/json' \
    -H 'anthropic-version: 2026-10-21' \
    -H 'anthropic-beta: managed-agents-2026-04-01' \
    -H "Authorization: Bearer $ANTHROPIC_API_KEY" \
    -d '{
          "name": "python-data-analysis",
          "config": {
            "type": "cloud",
            "networking": {
              "type": "limited",
              "allow_package_managers": true,
              "allowed_hosts": ["api.example.com"]
            },
            "packages": {"pip": ["pandas", "numpy"]}
          }
        }'
```

**Headers.** The request sends two of the endpoint's three optional headers. `anthropic-version` carries a version string, and `anthropic-beta`, which specifies one or more beta versions to use, carries `managed-agents-2026-04-01`. The third optional header, `anthropic-workspace-id`, is left out here.

**Network.** The `limited` policy restricts what the environment's container can contact. The array `allowed_hosts` lists, as strings, the domains that the container can reach, so the one service the task calls is entered there. `allow_package_managers` is `true` because the body specifies `packages`.

**Packages.** Both libraries are Python packages, so they go under the `pip` key.

**Response.** A successful call returns the new environment as a `BetaEnvironment` object, including three time fields in RFC 3339 format. An excerpt looks like this:

```json
{
  "id": "env_011CZkZ9X2dpNyB7HsEFoRfW",
  "archived_at": null,
  "created_at": "2026-03-15T10:00:00Z",
  "updated_at": "2026-03-15T10:00:00Z"
}
```

`created_at` records when the environment was created and `updated_at` records its last update. `archived_at` holds a timestamp only for an archived environment, which is why it is null in this response.